PR Steward, the Claude feature that pushes commits to pull requests to address review feedback and attempts to fix failing checks, can also work on a bot's pull requests in a github.com repository. Turning it on for a bot takes four steps. List the bot in `.claude/skills/steward/SKILL.md` on the default branch, set the repository's **Steward** option to **On** or **On (including drafts)**, check the **Runs for** setting, and test on one of the bot's pull requests. The second and third steps require the Owner role or the Claude Ship Admin permission.